A travel-planning app shows an agent's itinerary as it is written. When a laptop sleeps and wakes, the backend reconnects, and travelers either see paragraphs twice or miss whatever the agent wrote during the gap.

Claude Managed Agents, reached through `client.beta()` in the Anthropic Java SDK, has a reconnect pattern for this. A session (one running conversation with an agent) keeps a history of events that can be listed, and it offers a live stream too. When reconnecting mid-session, open the stream, list the past events before reading it, and collect their IDs in a set. Then tail the live events, skipping any whose ID is already in the set.

The history covers what happened while the app was away. The ID check matters because an event can appear in both history and stream, and it should be processed once.